Neither C# nor Go lets the loop around Anthropic's beta tool runner for the Claude API veto a tool by sending messages on its behalf. The C# function executes even after `runner.PushMessages(...)`, and Go offers no take-over, since `AppendMessages` is not one. A tool that needs a person's consent therefore has to ask for it in its own code. That place is the tool's handler in Go and the `Run` method in C#, which returns a "user declined" result when the answer is no.